Does it matter how a Claude model tier would score at high effort once it has already met the quality floor at low effort? In an eval-driven search whose goal is lower cost, it does not. The higher-effort settings are more expensive than the one that passed, so a pass there loses on price and a fail loses anyway. Skipping them is the row-drop in the model × effort cost walk, and because it rests on cost alone it is robust to eval quality that fails to climb steadily with effort.